**Q: How does deleting a TRES Finance rollup rule work in practice, and what comes back if it doesn't go through?**

Deletion uses the GraphQL mutation `deleteSubTransactionRollupRules`, which takes a list of integer rule IDs:

```graphql
mutation DeleteRollupRules($ruleIds: [Int]!) {
  deleteSubTransactionRollupRules(ruleIds: $ruleIds) {
    results { deletedIds failures { ruleId reason } }
  }
}
```

`deletedIds` holds the rules that were removed, and `failures` gives a `ruleId` and `reason` for each rule that was not. A failure typically means the rule is already active, since only PENDING rules can be deleted through the API.

The tres-rollup-rules skill in the TRES Finance plugin for Claude Code tells Claude to list the rules first so you can identify the right ones, confirm the IDs with you before deleting, and then report both the deleted IDs and the failures with their reasons.